Most, though not all, of the project chat messages missing from Claude Enterprise Analytics API results were due to be counted from November 24, 2026, according to an announcement the day before. A message sent once a chat had moved into a Cowork cloud session is an example. Counts already pulled for November 20, 2026 (UTC) onward could change, and older days would keep their values. The endpoints involved were List User Activity with the `project_id` filter and Get Chat Project Usage.